Token counts from last week's eval are already summed for a hotel chain's review-response writer, which reaches Claude through Bedrock. The developer is about to multiply them by a first-party price list copied from another project.

That list is the wrong one. When an eval hill-climb (a loop that reruns a fixed eval after each change) is costed, tokens are converted to dollars at the per-token prices of the provider that serves the requests. First-party prices apply to first-party traffic. For Bedrock, Vertex or another provider, the prices have to be looked up or asked for. Cached reads also deserve their own line in the calculation, since they cost less than base input tokens, and their price differs by model. The sum of these products is the cost of one pass at one rep.